Hoping to shrink request bodies, the developer of a construction site assistant sends his rarely used tools on the first call only and drops them from later calls. He assumes that the API remembers them.

That misreads `defer_loading`, the field that marks tools for on-demand loading with the Claude API's tool search tool on Claude 4.5 and later models. The field decides what goes into Claude's context window. It does not reduce what the request carries. The full definition of every tool, deferred or not, belongs in the `tools` array on every request.

The API needs those definitions server-side for two jobs. It runs the search against them, and it expands `tool_reference` blocks, the pointers to discovered tools, into complete definitions. The fix is to build one `tools` list, holding the search tool and all definitions, and pass that same list each turn.